**One style setting for four documents**

Styling for a differentiated lesson set rendered in Word is declared once and reaches the teacher plan together with all three student tier worksheets. An individual document can still depart from it by carrying an override of its own. In Anthropic's `k12-lesson-differentiation` skill, the setting that covers the whole set on the Word path is the top-level `theme` in `differentiation.json`, and the exception is a per-document `theme`.